**US-only inference in Claude Enterprise: scope and cost**

Inference is the step in which a model takes a request and computes its response. Claude Enterprise has a setting that keeps this step in the United States. Anthropic has made the setting, called US-only inference, generally available, and it is self-serve: a Claude Enterprise organization on a usage-based plan can switch it on itself.

When the setting is on, inference runs on US servers. This holds across every Claude app, so one organization-level switch covers all of them.

The setting has three limits. The first concerns storage: US-only inference doesn't control where data is stored. The second concerns connectors, the links between Claude and other services: the setting doesn't control where they process data. The third concerns the Claude API, to which the setting doesn't apply. The word "inference" in the name therefore marks the boundary of the setting. It governs where the model runs for Claude apps, and the location of stored data and of connector processing are separate matters.

Keeping inference in the US also changes what an organization pays. For as long as the setting is on, usage on Claude Opus 4.6, Claude Sonnet 4.6, and later models is billed at 1.1x standard API rates, which is 10 percent above those rates. Standard API rates serve here as the baseline for the price, even though the Claude API itself falls outside the setting.